**The `data` field of `BetaSelfHostedWork`**

`data` holds the actual work to be performed for a work item, which is a unit of work in a Claude API self-hosted environment (beta object `BetaSelfHostedWork`). Its value is a `BetaSessionWorkData` object with two fields. `type` gives the type of work data and is `"session"`, and `id` is a string with the session identifier, such as `session_...`.

```json
"data": {
  "id": "id",
  "type": "session"
}
```